Claude Platform on AWS provides mid-conversation system messages, which add system instructions partway through a conversation, in two products. In the Messages API, the developer appends a message with `role` `"system"` to `messages` where the instruction starts to apply. In Managed Agents, the developer sends a `system.message` event, which applies to that turn and all later turns. Both products support an identical set of ten Claude models on this platform.